A developer who joined the rotation yesterday sees a structured weekly post from Claude in the incident channel and asks what each part is for.

That post follows the template in the `handoff` skill of Anthropic's On-Call Kit, which has Claude post a channel message with the full doc attached or linked. The message opens with this title:

```
📋 On-call handoff — week of {{date}}
```

An Exec summary comes first, giving incident and page counts and anything systemic in one clause. It is followed by On-call health, Intake health, Watch this week, Start here, and a Full doc link.

The last line is meant for newcomers like her. It points to `ONBOARD.md`, which explains how to read a diagnosis, challenge one, or silence a routine.